**Why a Claude Code mod keeps writing the prompt cache and never reads it**

A cache entry is reused only when a later request begins with the same prefix and arrives within the entry's TTL, its lifetime. Break either condition and each request writes a fresh entry. A changed `system`, for example, causes a miss, because `system` precedes `prompt` in the prefix. Long gaps between calls have the same effect. In a mod that calls `$.model.complete`, the symptom is visible in the result's `usage` object: all calls report tokens under `cache_creation_input_tokens`, and no call reports any under `cache_read_input_tokens`.